**Q: One of our machines was still down when the day ended. I believe its minutes stay out of the downtime total on the claude-for-manufacturing pulse day record. Correct?**

Correct. The pulse day record, written by the `morning-plant-pulse` skill, counts outages still open at the day's end in the required integer `open_outages`. The minutes of those outages are null, not 0, and they sit outside the downtime total.

Another required integer tracks a second group that is kept apart. `blocked_safety_unknown` counts diagnosis records held out because their `safety_flagged` value is missing. Those records stay outside every ranking, every total and every price.